**Claude Code install on Windows. Got `The token '&&' is not a valid statement separator`. Fix?**

You're in PowerShell, but the command you ran is the CMD installer, the one that chains its steps with `&&`:

```batch
curl -fsSL https://claude.ai/install.cmd -o install.cmd && install.cmd && del install.cmd
```

That line is meant for a Command Prompt window. PowerShell has a Claude Code installer of its own, and you can run it in the window you already have open:

```powershell
irm https://claude.ai/install.ps1 | iex
```

Once it finishes, start a new terminal and type `claude --version`. A version number in the output means Claude Code is installed.